**Q: Block binding in the Claude beta Messages API: if I pass an empty object, is that invalid?**

No, an empty object is valid. `BetaThinkingBlockBinding` is the object that holds the controls for block binding, meaning what happens when a thinking block that your request sends back fails the conversation check. A block fails that check if it came from a different conversation or if the messages before it have changed since.

Every field on `BetaThinkingBlockBinding` is optional. Passing `{}` therefore means that every control takes its default value. You only need to include a field when you want behavior that differs from the default.